An online retailer has shut down an old deployment pipeline, and Kwame, who administers the company's Anthropic organization, wants to retire the sign-in rule that was set up for it. He is looking for the call that does this.

In the Claude API the rule is a federation rule, and the beta operation he wants is Archive Federation Rule. It is a `POST` to the rule's own path with `/archive` on the end:

```
POST /v1/organizations/federation_rules/{federation_rule_id}/archive
```

Kwame substitutes the rule's ID for `{federation_rule_id}`. The `/archive` suffix is what sets this call apart, since a `POST` to the same path without it is Update Federation Rule.

The request must carry an OAuth access token with the `org:admin` scope, which comes from `ant auth login --scope org:admin` or a workload identity federation rule. An Admin API key is not accepted.